Daniel writes product descriptions for a furniture retailer through an internal tool built on Claude with Amazon Bedrock. His instructions have grown into one long paragraph that mixes brand rules, product data and sample text, and he keeps adding sentences without any method.

For guidance on writing those instructions, he can turn to the "Prompt engineering" part of the Claude Academy course "Claude with Amazon Bedrock". After an opening lesson on prompt engineering, it has four lessons on technique: being clear and direct, being specific, structuring with XML tags and providing examples.

The XML tags lesson concerns structure, which is what his mixed paragraph lacks, and the examples lesson relates to his sample text. Daniel can check his understanding afterward with the quiz on prompt engineering that finishes the part.